**Giving an agent web tools and nothing else**

An agent whose only job is reading the web needs two tools. In Claude Managed Agents (beta), the way to get there is to switch the toolset off with `"default_config": {"enabled": False}` and list the exceptions under `configs`. The Claude Cookbook orchestrator-pattern notebook (July 2, 2026) uses this shape in Python for the low-cost agent that an orchestrator delegates reading to, passing it to `client.beta.agents.create` under the name `search-worker`.

```python
import anthropic

client = anthropic.Anthropic()

web_only = [
    {
        "type": "agent_toolset_20260401",
        "default_config": {"enabled": False},
        "configs": [
            {"name": "web_search", "enabled": True},
            {"name": "web_fetch", "enabled": True},
        ],
    }
]

worker = client.beta.agents.create(
    name="search-worker",
    model="claude-sonnet-5-5",
    tools=web_only,
    system="Use web_search and web_fetch to find the answer, then call send_to_parent.",
    betas=["managed-agents-2026-04-01"],
)
```